**Review notes: repository connections for a Claude Security project**

A teammate drafted the connection list for a new project in Claude Security, the vulnerability-scanning capability built into Claude (beta, Enterprise plans). The draft proposes four ways of writing one GitLab address:

```
A  https://GitLab.com/Group/Project
B  https://user:password@gitlab.com/group/project
C  https://gitlab.com:443/group/project
D  https://gitlab.com/group/project
```

**Use D.** For Git providers other than GitHub, including GitLab, Azure DevOps and Bitbucket, Claude Security takes the repository's https address plus an auth token able to read that repository. The address must be lower case, which rules out A. It must have no user name or password, which rules out B. It must have no port, which rules out C, and a query is excluded as well.

**The question "do we have to mirror this to GitHub first?" can be closed.** Claude Security projects accept repositories from GitHub.com, from GitHub Enterprise Server, and from other Git servers through an auth token, publicly accessible self-hosted servers among them.

**The GitHub Enterprise Server repository uses a different route.** For both GitHub.com and GitHub Enterprise Server, an owner installs the Claude GitHub App (github.com/apps/claude) and grants it access to the repositories the team wants scanned.

**One network item is missing from the draft.** A GitHub Enterprise Server instance, or an instance of another Git provider, has to allow inbound traffic from the addresses in the Outbound IP addresses list so that Claude Security can reach the repositories. Add that list to the allowlist on the instance.